**We pushed Manual mode as the managed default, so nobody on our team can use auto mode in Claude Code anymore, right?**

Not quite. A managed `permissions.defaultMode` decides which permission mode terminal sessions start in, and developers remain free to switch those sessions to auto mode, where a classifier model reviews actions instead of the person at the keyboard.

Removing auto mode takes a separate key. In managed settings, set `permissions.disableAutoMode` to `"disable"`:

```json
{
  "permissions": {
    "defaultMode": "default",
    "disableAutoMode": "disable"
  }
}
```

Here `default` is the config value for Manual mode. With auto mode turned off, a session that requests `auto` through a flag or a settings file starts in Manual instead.